**Q: `admin` is the only `ant` profile on this machine, so I have nothing to switch back to. What's the cleanup?**

Log out of everything:

```bash
ant auth logout --all
```

This revokes the tokens on the server and removes every profile and credential, so the profile you used for the `org:admin` sign-in to your Claude Console organization doesn't stay the active one.

That command is meant for your situation, where no other profile exists. Someone who does have another profile should switch the `ant` CLI back to whichever one was active before the admin sign-in. If that was `default`, the command is:

```bash
ant profile activate default
```